# Modern and legacy servers on the MCP stdio transport

In the stdio transport of the Model Context Protocol (MCP), specification 2026-07-28, the client launches the server as a subprocess and exchanges newline-delimited JSON-RPC messages with it over `stdin` and `stdout`. The server process that starts up may belong to either of two protocol eras. *Modern* MCP versions carry metadata on each request. A *legacy* version instead requires an `initialize` handshake.

A client that supports both eras has to learn which kind of server it has started. The rule for such a client is that it SHOULD send `server/discover` as a probe ahead of every other request. Because the probe is written in the modern style, it states a version the modern way: the client puts its preferred modern protocol version in the request's `_meta` field. On stdio all request metadata travels inline in the JSON-RPC message body, since there is no header layer.

The probe can end in three ways:

| What comes back | What it shows |
|---|---|
| A `DiscoverResult` | The server is modern. |
| A recognized modern JSON-RPC error, such as `UnsupportedProtocolVersionError` | The server is modern but does not support the version that was requested. |
| Any other error, or silence past a reasonable timeout | The server is legacy. |

The first row is the straightforward case. A `DiscoverResult` includes `supportedVersions`, and the client picks from it a version that both sides support, then carries on with its requests. Of the three rows, only the last identifies a legacy server. An error reply does not prove that the server is old, because a modern server that rejects the requested version also answers with an error.